Transaction cost analysis (TCA), markouts, P&L explain, event studies and venue comparison are routine analyses on a trading desk that can be covered by skills, so that traders run them with Claude inside a sandbox. These five are the examples named in the trading and execution part of "The AI Investment Firm", Anthropic's guide, for its sandboxed trader-analysis use case.